**Why back-to-back `user` messages don't split two results**

The Claude API combines consecutive `user` messages, so a developer who appends a second one to deliver another result for the same tool call has not separated the two results. Only a response from Claude separates them. This matters when a slow custom tool finishes mid-request: its output has to wait for Claude's reply and then travel in the next message. The requirement comes from async tools, the feature in which a call is first answered as `running` and its output arrives afterward as a late result.